**No more pasting terminal output into the chat in VS Code**

Leo is learning web development in VS Code. Each time a build fails, he copies the command and its error text from the terminal, pastes it to Claude, and then types out which files he has open.

Claude Code in VS Code can look for itself. The 2.1.345 release (December 10, 2026) added tools that let Claude see recent terminal commands together with their output, and list the open tabs. Leo can ask about the command he just ran without copying anything.

He also stays in control of these tools. Permission rules, which govern what Claude may do, can make each tool ask first or turn it off. Leo could have Claude ask before viewing terminal commands while leaving the tab list available. These tools were added for VS Code.